**Q: Before I adapt the dynamic spawn example: could a helper spawn its own helpers or kill a sibling? What exactly does each one get?**

Not as written. In the async subagents pattern of the Claude Cookbook's async multi-agent orchestration recipe (Anthropic Python SDK with `asyncio`), a helper receives the `sleep` tool plus `BASE_TOOLS`, which holds `send_message` and `wait_for_message`. The management tools `create_subagents`, `get_status` and `kill_subagents` go only to the lead.

```python
h = hub.new_name()
helpers[h] = asyncio.create_task(
    run_agent(
        hub,
        h,
        system=f"You are {h}, a helper.",
        first_user_turn=f"{base}\n\n{suffix}".strip(),
        tools=[SLEEP, *BASE_TOOLS],
        extra_dispatch={"sleep": dispatch_sleep},
    )
)
```

The shared message hub's `new_name()` hands out helper1, helper2 and so on. `run_agent` is the recipe's tool-use loop, and each task is stored in the `helpers` dict under its name. `base` and `suffix` are the lead's instructions, and `extra_dispatch` routes `sleep` calls to their handler.